Logging out of Claude Code with `/logout` or `claude auth logout` can sign the process out while leaving it unconfirmed whether your account is gone from `~/.claude.json`. This happens when the save fails to land or when Claude Code can't read the file back. On Linux or Windows, a key created by a Console login could still be in the file as well. Running `claude auth logout` in a shell attempts the save again. The message for this case reads:

```text
Your account or API key may still be in the config file. Run claude auth logout.
```